**Q: Is FastMCP some third-party wrapper? I assumed the official SDK made you write tool schemas by hand.**

No. According to the Python MCP Server Implementation Guide in Anthropic's mcp-builder skill (anthropics/skills on GitHub), the official MCP Python SDK itself provides FastMCP, a high-level framework for building MCP servers. Hand-written schemas are not needed, because FastMCP generates a tool's description and `inputSchema` automatically from function signatures and docstrings.

The guide credits FastMCP with two further features. It integrates Pydantic models for input validation, and it registers tools through a decorator, `@mcp.tool`. The import shows that the class lives in the SDK's `mcp` package:

```python
from mcp.server.fastmcp import FastMCP
```